Fatima builds a monitoring page for a market-research firm. Some sessions are run by one agent working alone, while others have a lead agent that hands pieces of work to helpers. Her page must tell them apart and list the possible helpers.

The session object from the beta Create Session endpoint for Claude Managed Agents on Amazon Bedrock (`POST /anthropic/v1/sessions`) answers both questions in `agent.multiagent`. The field is null when the agent is single-threaded. Otherwise it is a resolved object with `type: "coordinator"`, and its `agents` array holds the full agent definitions that the coordinator may spawn as session threads.

With the response parsed into a Python dictionary:

```python
multi = session["agent"]["multiagent"]
if multi is None:
    print("single-threaded")
else:
    for member in multi["agents"]:
        print(member["id"])
```